`gateway.replicaCount` is the Helm value to choose for the second install when you change the certificate option of an MCP tunnel in Claude Enterprise. Pick it so that all installs total at most three tunnel clients (pods and hosts). One default install has two, so a second install beside it uses `1`:

```yaml
gateway:
  replicaCount: 1
```

If three clients already run, lower one install's count and apply that change first.